The Claude Compliance API response `Local sessions are not available.` (status 404) means that the endpoints for sessions run on users' machines are unavailable to your parent organization. The list endpoint returns it too, and the session ID plays no part. No key, scope, or setting on the customer side changes the result. The condition can be temporary; when it persists, contact your Anthropic representative and supply the `request-id` response header.